**`original_width` in `to_relative_coordinates`: my file's width or the shrunken one?**

Use your file's. This Python helper takes a pixel coordinate returned by Claude and produces relative coordinates in [0, 1]. Both `original_width` and `original_height` describe the image you uploaded, because the function derives the resized dimensions itself by calling `resized_size`, which computes the size Claude resizes an image to.

```python
import math

def count_image_tokens(width, height):
    return math.ceil(width / 28) * math.ceil(height / 28)

def resized_size(width, height, max_edge=1568, max_tokens=1568):
    def fits(w, h):
        return (
            math.ceil(w / 28) * 28 <= max_edge
            and math.ceil(h / 28) * 28 <= max_edge
            and count_image_tokens(w, h) <= max_tokens
        )

    if fits(width, height):
        return (width, height)
    if height > width:
        resized_h, resized_w = resized_size(height, width, max_edge, max_tokens)
        return (resized_w, resized_h)
    aspect_ratio = width / height
    lo, hi = 1, width
    while lo + 1 < hi:
        mid = (lo + hi) // 2
        if fits(mid, max(round(mid / aspect_ratio), 1)):
            lo = mid
        else:
            hi = mid
    return (lo, max(round(lo / aspect_ratio), 1))

def to_relative_coordinates(x, y, original_width, original_height,
                            max_edge=1568, max_tokens=1568):
    resized_w, resized_h = resized_size(
        original_width, original_height, max_edge, max_tokens
    )
    return (x / resized_w, y / resized_h)
```

For a 1075x1520 upload on a standard-tier model, pass 1075 and 1520. The defaults suit the standard resolution tier, while high-resolution-tier models take `max_edge=2576` and `max_tokens=4784`.